The 3-statement-model skill, part of the model-builder plugin in Anthropic's anthropics/financial-services GitHub repository, tells Claude to study a template's existing layout before populating it. Its row review asks Claude to locate the model title at the top of each tab, identify section headers and their visual separation, and find the units row that indicates $ millions, % or x. Claude also notes the column headers that distinguish Actuals from Estimates, confirms period labels such as FY2024A and FY2025E, and tells input cells from formula cells, which font color typically distinguishes. The aim is correctly placed data and intact formulas.